**What shape does the vault listing response have?**

*I'm writing a parser for the Claude API's List Vaults call. What top-level fields should I handle, and how can I tell I've hit the end?*

Two fields come back from the beta `GET /v1/vaults` endpoint. The first, `data`, is an array of `BetaManagedAgentsVault` objects containing the vaults on the current page. The second, `next_page`, is a pagination token string for the following page.

Your end-of-list signal is `next_page` being null, which means there are no more results. While it holds a string, such as `page_MjAyNS0wNS0xNFQwMDowMDowMFo=`, pass it as the `page` query parameter on the next request. Both fields are typed as optional, so write the parser to allow for that.